**Q: One of our team members asked for a higher spending cap. Is there an API call to say yes to that?**

Yes. The Claude API's beta organization endpoints include Approve Spend Limit Increase Request, which approves a pending request from a member for a higher spend limit. Send a POST to `/v1/organizations/spend_limit_increase_requests/{spend_limit_increase_request_id}/approve`. The path parameter `spend_limit_increase_request_id` is the ID of the request you want to approve, and the body carries the new limit:

```bash
curl https://api.anthropic.com/v1/organizations/spend_limit_increase_requests/$SPEND_LIMIT_INCREASE_REQUEST_ID/approve \
    -H 'Content-Type: application/json' \
    -H 'anthropic-version: 2026-10-21' \
    -H "Authorization: Bearer $ANTHROPIC_API_KEY" \
    -d '{"amount": "50000", "period": "monthly"}'
```

The endpoint is for requests that are still pending. The ID in the path identifies the increase request itself, not the member and not an existing spend limit.